**Q: First time writing `mcp-gateway.yaml` for MCP Tunnels. Which fields must I fill in, and which can I skip?**

Four fields are required in the MCP Gateway configuration for MCP Tunnels (private beta): `listen_addr`, `tls.cert_file`, `tls.key_file` and `routes`, which maps a hostname or prefix to an upstream URL.

`log_level` accepts debug, info, warn or error and defaults to `info`. `shutdown_timeout`, the wait for in-flight requests during graceful shutdown, defaults to `30s`. `tunnel_domain`, the base domain for prefix route resolution, has no default. When it is set, route keys are subdomain prefixes.

```yaml
listen_addr: ":8080"
tunnel_domain: abcd1234.tunnel.anthropic.com
tls:
  cert_file: /data/tls.crt
  key_file: /data/tls.key
routes:
  docs: http://docs-mcp.internal:8080
```

This example is for Docker Compose. On Helm, the chart manages `listen_addr`, `tls` and `tunnel_domain`.